**Server-side fallback: the request sequence**

Server-side fallback (beta, Claude Messages API) follows a short sequence. The app sends a request containing the `fallbacks` field to the requested model. If that model declines and the refusal is eligible for fallback, the API passes the same request on to the fallback model. An answer from the fallback model goes back to the app. Should the fallback model decline too, the app gets the last refusal.